# Troubleshooting: a requested scope is missing from a `wag` credential

**Context:** workload authorization grants (WAG) in Claude Managed Agents, a by-request beta on the Claude API that lets an agent call an MCP server as itself.

**Symptom:** you passed the `auth` object to the `ant` CLI through standard input with `scope` set to `tickets:read`, yet the created credential doesn't show that scope.

**Cause:** some `ant` releases silently drop `scope` when it arrives through standard input.

**Effect:** `scope` is the optional, space-separated list of OAuth scopes to request. When it is absent, the authorization server applies its default scope or refuses the request.

**Fix:** the field is immutable, so replace the credential. Pass `auth` with the `--auth` flag this time:

```bash
ant beta:vaults:credentials create \
  --vault-id vlt_011CZkZDLs7fYzm1hXNPeRjv \
  --display-name Tickets \
  --auth '{type: wag, mcp_server_url: "https://mcp.example.com/mcp", scope: "tickets:read"}'
```

The same credential can be created over HTTP:

```bash
curl --fail-with-body -sS \
  https://api.anthropic.com/v1/vaults/vlt_011CZkZDLs7fYzm1hXNPeRjv/credentials \
  -H "Authorization: Bearer $(ant auth print-credentials --access-token)" \
  -H "anthropic-version: 2026-10-21" \
  -H "anthropic-beta: managed-agents-2026-04-01" \
  -H "content-type: application/json" \
  -d '{"display_name": "Tickets", "auth": {"type": "wag", "mcp_server_url": "https://mcp.example.com/mcp", "scope": "tickets:read"}}'
```

In both commands, replace the vault ID, server URL, and scope with your own values. The cURL version takes its bearer token from CLI sign-in, and any supported credential can go in that header instead.

**If `scope` is present and access is still narrower than requested:** the authorization server has the final say over which scopes it grants, whatever the credential asks for.